**I'm about to create our first group-to-role mapping in Claude for Government. Any trap I should know about? Also, can I make a group Primary Owner?**

The trap is locking out an Owner. Start by mapping a directory group that contains all of your organization's Owners to **Owner**. Once the organization has any role mapping, directory-linked members other than a Primary Owner get their mapped role, or **User** when none of their groups is mapped, so an Owner missing from that group can lose access to the admin portal.

As for Primary Owner, no: the Group mappings page doesn't let you map a group to that role. You grant Primary Owner on the Users page instead.